Enterprise-managed auth, the model that lets an admin authorize a Claude connector once for a whole organization, is available on two plans: Team and Enterprise. Its two identity options are at different release stages. IdP-managed auth, which works through the organization's identity provider (IdP), is generally available. Claude-issued auth, which works without an identity provider, is in beta.